An operations engineer named Tomás is building an alert table for a nightly job that pushes updated plugin files to his company's Claude Enterprise organization. He wants a row for every named failure that arrives as HTTP 400.

The job uses the Plugins API endpoint Create Plugin Version, `POST /v1/organizations/plugins/{plugin_id}/versions`, which adds a version to an organization-owned Plugin. Three of its specific error codes come with status 400:

- `cmek_key_disabled`
- `cmek_key_network_blocked`
- `unsupported_charset`

Each appears in the response body as the value of `error.details.error_code`, so Tomás keys his table on that field. He adds a catch-all row too, since the general HTTP errors can also come back. The Plugins API is limited to Claude Enterprise; it is unavailable to Claude Platform (Claude Console) organizations and to organizations with HIPAA readiness enabled.